"Reports and Dashboard" is scenario 9 of the integration tests in Canopy's `BUILD_PLAN.md`, found in the archived anthropics/riv2025-long-horizon-coding-agent-demo repository. After a full sprint is completed, the Burndown Chart must show an ideal line against an actual line for it. The Velocity Chart must include the sprint in its history, and both sprints once a second one is completed. The Sprint Report must list completed issues with commitment versus completion stats, and the dashboard's recent activity must show the sprint completion.